A platform engineer who recently joined a cruise line notices that itinerary planners mention Claude in Slack channels and get replies in the thread. Her manager asks her to find out how much of this setup can be run from code.

What she is seeing is Claude Tag: Claude acting as a Slack teammate that answers in the thread after someone mentions it in a channel. The programmatic side is the Claude Tag API, a beta for Claude Enterprise organizations only.

It covers two areas. The first is settings: her code can change and audit Claude Tag's settings for Slack channels and workspaces. The second is access: her code can control what Claude can reach in those channels and workspaces. Some tasks, such as connecting a Slack workspace, remain in claude.ai.